Before approving two weeks of optimization work, an engineering director at an insurance-claims startup wants to see what each proposed change is worth. The team's developer has only a list of ideas for their Claude agent and no numbers beside any of them.

Anthropic publishes a runnable notebook that shows how such numbers are produced: the cookbook on cost optimization for the Claude API, at platform.claude.com/cookbook/cost-optimization-cost-optimization. It takes a working agent, applies cost levers one at a time, and reports cost per task after each step. A lever is any control that changes spend, such as prompt caching or effort.

Since each step adds a single lever, the change in cost per task can be attributed to it. The developer can run the notebook, show the director the step-by-step figures, and follow the same method on the claims agent.